**Cancelling in Claude for Android**

Claude for Android provides these steps for cancelling a Pro, Max, or Ultra subscription bought through the app:

1. Open the side menu.
2. Tap the gear (or your initials or photo) at the bottom.
3. Tap "Billing."
4. Tap "Manage subscriptions" and follow the prompts in Google Play.

If the app has already been removed from the device, the Play Store resource "Cancel, pause, or change a subscription on Google Play" has instructions to unsubscribe. Cancelling at least 24 hours before the next billing date avoids the next charge.